An accuracy of 95% in product information is one of the yardsticks Anthropic offers for judging the quality of a retail AI pilot. Alongside it sit two others: customer service satisfaction matching or exceeding human agents, and ratings of brand voice consistency. All three appear under quality metrics in Step 2, "Launch a pilot," of Anthropic's Enterprise AI Transformation Guide for Retail.